**When I ask Claude to chase a review until it's done, won't it just know what "done" means?**

Tell it explicitly. A prompt that asks Claude Tag to chase an approval in Slack should define what "done" includes, because a review can be commented on without being approved. One sentence at the end of the message handles it, as in this example for a design review:

```text
@Claude every weekday, check the design review discussed in this thread. If it's gone two weekdays with no reviewer reply, nudge them here; when an approval lands, post that it's done. Done means approved, not just commented on.
```

The same advice applies when the item is a contract with legal or a pull request waiting on a reviewer.